**Which import and which capabilities do I need before Zoom App instances can message each other?**

The app communication example in the Zoom plugin (partner-built, in Anthropic's knowledge-work-plugins repository) imports the Zoom Apps SDK from `@zoom/appssdk` and then passes four capabilities to `zoomSdk.config()`, along with version `'0.16'`:

```javascript
import zoomSdk from '@zoom/appssdk';

await zoomSdk.config({
  capabilities: ['connect', 'postMessage', 'onConnect', 'onMessage'],
  version: '0.16'
});
```

Two of the capabilities, `connect` and `postMessage`, match the methods the app calls to link up and send data. The other two, `onConnect` and `onMessage`, match the events it listens for when the other instance connects or sends something.